**How to refresh the report at the end of a hill-climbing round**

These steps apply to the `/claude-api hillclimb` workflow of the claude-api skill, in which an app is changed and re-scored against a fixed eval, round after round.

1. Wait until the eval runner's process has exited. While the runner is still appending results, the row for the new variant (that round's version of the app) reflects only the cases that have landed. The full viewer marks this with a partial `N/M cases` badge, while the lite report simply displays a smaller case count. Publish neither.

2. Pick the builder. From the skill's base directory, look for `shared/evals/report/build-report.mjs`, the full viewer. If it is missing, fall back to `shared/evals/report/build-report-lite.mjs`. Run the chosen script with `node` or `bun`.

3. Run it on the flow directory, `.claude/hillclimb/<flow>/`. Do this every round, together with updating the status table, so that the visual drill-down stays in step with the numbers.

4. Repeat the spot-checks made before the loop began, this time on the new round's row. Look at the status table and, with the full viewer, at its Summary tab. Each metric column and each performance column has to be there, has to hold a plausible value, and has to fit the change made this round.

5. Open one trace, the recorded conversation for a case. In the full viewer, the transcript should appear as separate turn cards; one undivided blob of text fails the check. With the lite report, follow a trace link and confirm that the file is a JSON list of `{role, content}` turns.

Point anyone at the report only after these checks pass.